**Q: How does the Claude apps gateway decide what a request costs against a spend cap, especially with Bedrock inference-profile ARNs that don't name a model?**

Its usage meter picks rates in this order:

1. A matching `pricing.overrides` row for the upstream (provider) that served the request (v2.1.227 or later).
2. List price for the upstream model ID, the string sent to the provider, when the Claude Code cost table recognizes it. The table accepts Anthropic, Amazon Bedrock, Google Cloud's Agent Platform, and Microsoft Foundry ID forms.
3. List price for the `models[].id` you mapped to that upstream ID, for strings with no model name, such as a Bedrock application-inference-profile ARN or a Foundry deployment name (v2.1.218 or later).
4. The unknown-model tier, $5/$25 per million input/output tokens.

Without an override, your ARN falls under step 3.